**Q: Which headers does the Claude API's batch results call take?**

The Retrieve Message Batch results endpoint, `GET /v1/messages/batches/{message_batch_id}/results`, accepts three headers, and all three are optional:

- `anthropic-version`, a string, for example `2026-10-21`
- `anthropic-beta`, an array of AnthropicBeta values
- `anthropic-workspace-id`, a string

Credentials are sent alongside these. A direct request to `api.anthropic.com` typically sets the version and passes an API key as a bearer token:

```bash
curl https://api.anthropic.com/v1/messages/batches/$MESSAGE_BATCH_ID/results \
    -H 'anthropic-version: 2026-10-21' \
    -H "Authorization: Bearer $ANTHROPIC_API_KEY"
```

A request on Claude Platform on AWS also passes `anthropic-workspace-id`, set to the value of `$ANTHROPIC_AWS_WORKSPACE_ID`.